**Declaring `io.modelcontextprotocol/enterprise-managed-authorization` in an MCP client**

`io.modelcontextprotocol/enterprise-managed-authorization` is the identifier of the Model Context Protocol (MCP) extension that lets an organization control MCP server access through its identity provider. An MCP client that supports the extension must declare it in its per-request capabilities. The identifier is a key with an empty object as its value, placed inside `extensions` under `params._meta["io.modelcontextprotocol/clientCapabilities"]`:

```jsonc
{
  "jsonrpc": "2.0",
  "id": 1,
  "method": "...",
  "params": {
    // Other fields...
    "_meta": {
      // Other fields...
      "io.modelcontextprotocol/clientCapabilities": {
        "extensions": {
          "io.modelcontextprotocol/enterprise-managed-authorization": {},
        },
      },
    },
  },
}
```